Mateo, a game studio programmer, only wants the coding sessions left on his workstation from an earlier install. He has no web chats worth keeping and hopes to avoid dealing with them. A coworker mentioned seeing four screens during her own move, which made him expect a long process.

The **Import from Claude** wizard in Claude Desktop on third-party (3P) has three steps: **Chats** for the claude.ai export, **Claude & Code** for local sessions on the machine, and **Review**. Any step he doesn't need can be skipped, so Mateo skips **Chats** and uses **Claude & Code**. That local option is turned off if his administrator has set `allowedOrganizationUuids` under `claudeAiImport`. His coworker's fourth screen was **Duplicates**, which appears after the import only when an imported project has the same name as one the user already has. He opens the wizard from **Settings > Import & export** with **Import…**.